# A conversation about Claude Mythos and adaptive thinking

*Two engineers are listing where Mythos models support adaptive thinking, the mode in which Claude sets its own reasoning length for each request.*

**Priya:** I started with the Claude API. It has Claude Mythos 5.2, 5.1 and 5, plus Claude Mythos Preview.

**Tomás:** Is Google Cloud the same?

**Priya:** Nearly. Claude Models on Google Cloud (Anthropic managed) matches the Claude API apart from Mythos Preview, which it doesn't list. Besides those three Mythos versions, the two share Claude Fable 5.2, 5.1 and 5, Opus 5.6, 5.5, 5, 4.8, 4.7 and 4.6, Sonnet 5.6, 5.5, 5 and 4.6, and Haiku 5.5.

**Tomás:** Bedrock is where I got confused, because there are two entries.

**Priya:** They split the Mythos versions differently. Amazon Bedrock has Mythos 5.1 and 5. Amazon Bedrock (bedrock-runtime) has Mythos 5.2 and 5.1 and leaves out Mythos 5.

**Tomás:** So only Mythos 5.1 is on both. What do they list outside that family?

**Priya:** Amazon Bedrock has Fable 5.1 and 5, Opus 5.5, 5, 4.8 and 4.7, Sonnet 5.5 and 5, and Haiku 5.5. The bedrock-runtime entry has all of those and also Fable 5.2, Opus 5.6, Opus 4.6, Sonnet 5.6 and Sonnet 4.6.

**Tomás:** Our inventory has a data handling column too. What goes in it?

**Priya:** Adaptive thinking is eligible for zero data retention, with restrictions that apply to Covered Models, and it is eligible for HIPAA readiness. Write the restriction next to the word "eligible", and note that the feature is offered on select models only.